**GA4 Audit by Markifact: scope and scoring**

GA4 Audit by Markifact is a plugin in the Claude plugin marketplace. GA4 is the abbreviation for Google Analytics 4, and the plugin's purpose is to audit a Google Analytics 4 property from within Claude. The listing opens with a one-line statement of that purpose: "Audit Google Analytics 4 in Claude."

The audit is made up of a stated number of checks. According to the marketplace listing, the plugin runs 58 checks on a GA4 property. Each of those checks receives its own score, and the score is one of three labels: Pass, Evaluate or Fail. The scale therefore has three values rather than two, with Evaluate standing alongside Pass and Fail.

Ten areas are named as the range that the 58 checks cover:

1. Settings
2. Retention
3. Attribution
4. Data streams
5. Traffic quality
6. Events
7. Key events
8. Ecommerce
9. Integrations
10. Personal data in URLs

The listing presents these areas as a span that begins with settings, retention, attribution and data streams and runs through to integrations and personal data in URLs. Events and key events appear as two separate entries. The figure of 58 is the total for the whole audit, and the three labels apply check by check, so a full run on one property amounts to 58 checks, each with its own Pass, Evaluate or Fail result.